**404 from the Compliance API organization settings endpoint**

`GET /v1/compliance/organizations/{organization_id}/settings` in the Claude Compliance API returns a 404 `not_found_error` in three cases: the `organization_id` is not among the organizations the key covers, the value is not a valid UUID, or the settings endpoint is not enabled for the parent organization. The message reads like this:

```text
organization `91012d09-e48b-438e-a489-1bebfd8fa6f9` not found in this organization's hierarchy
```

All three cases share this body on purpose, so the response does not disclose whether the organization exists.